**How to finish the Claude Academy course "AI Fluency for creative work"**

These steps cover the final stretch of the course, from the loop sections to the badge.

1. Work through The Inner Loop. Its lesson is "Description and Discernment".
2. Continue to The Outer Loop, whose lesson is "Delegation and Diligence".
3. Open the section called Putting it all together. It holds two lessons, and "AI roles as Delegation outcomes" is the first.
4. Take the second lesson of that section. It has the same name as the section, "Putting it all together", and no other lesson stands between it and the quiz.
5. Go to the Conclusion and badge section and start the course quiz. Claude Academy labels it "Quiz 1 of 1" and lists it at 6 minutes.
6. Move on to the completion badge, which is the item shown as up next after the quiz.

The "1 of 1" label means that the course has a single quiz. Someone planning the last session can count on one quiz of about six minutes by the listed time, placed after the final lesson. A learner who wants to revisit Delegation before the quiz has two lessons with that word in the title: "Delegation and Diligence" in The Outer Loop, and "AI roles as Delegation outcomes" in Putting it all together.